**Two products with different reach under EFS**

Picture one company providing Enterprise Frontier Safeguards (EFS) on Claude Platform through two products. The first is restricted to eligible end customers, while the second can also take on customers who aren't eligible. The restricted one is a coding assistant: users request whatever they like and receive Claude's code, which makes it promptable. The one with wider reach is a fraud check, classified as non-promptable because the product constrains what goes to Claude and what people see.